Can a dashboard for Claude's Managed Agents show the status lines that a streamed Messages API call gets from `display: "titles"`? It can't. The display setting lives inside the `thinking` field, and an agent doesn't have that field. Thinking titles, the beta feature behind those lines, are therefore limited to the Messages API. A dashboard that reports what an agent is doing should be built on session events instead.